**`v` and `V`: visual mode in Claude Code's vim editing**

`v` and `V` open visual mode from NORMAL mode in Claude Code's vim editor mode. Lowercase `v` starts a character-wise selection, and uppercase `V` starts a line-wise one. Motions then extend the selection, and operators act on it directly. Inside visual mode, the same two keys toggle between character-wise and line-wise selection, or exit. Claude Code does not support block-wise visual mode with `Ctrl+V`.